"Which of these can we ship without a beta flag?" asks the product manager of a car-rental support assistant. The team wants to alter instructions, available functions and reasoning depth while a chat is underway, for customers on several clouds.

Only mid-conversation system messages are generally available, on the Claude API, Claude Platform on AWS, Amazon Bedrock, Vertex AI and Microsoft Foundry. The related features are in beta on those five platforms, each with its own value:

| Feature | Beta value |
|---|---|
| Tool changes by reference | `mid-conversation-tool-changes-2026-07-01` |
| Tool changes by value or reference (not listed for Bedrock or Vertex AI) | `inline-tools-2026-09-15` |
| Turn-scoped (`clear_at`) system messages | `mid-conversation-system-clear-at-2026-08-21` |
| Per-message `effort` | `mid-conversation-output-config-2026-07-01` |

Platforms add limits on models or APIs. Bedrock's Converse API takes no mid-conversation system messages, and Claude Platform on AWS lacks per-message `effort` on Mythos models.